# Scoping a Hill-Climb on a Claude-Powered App

Hill-climbing means improving an app against a fixed eval in rounds: run the eval, read the failures, change something, and run again. In the `/claude-api hillclimb` workflow, the question of what may change is settled before the first round. The candidate levers are:

- the system prompt
- a specific skill or instruction file that the agent reads
- tool descriptions
- model choice or API parameters such as `effort`, `thinking` and `max_tokens`
- the agent loop or harness code itself
- all of these, meaning whatever moves the target

The recorded answer defines what gets edited in every round.

A second list accompanies the first: the parts of the prompt or code that are off-limits. This list is a hard constraint, and it holds even when a change to one of those parts looks likely to help. An owner who answers "whatever moves it" is still asked about exclusions, because nearly every app has something that must stay as it is. Typical entries are a compliance disclaimer, a tone requirement, or a tool that a contract requires.

The goal of the climb affects how carefully one lever must be ruled on. When the aim is lower cost or lower latency, the choice of model and the API parameters (`effort`, `max_tokens`, caching) usually have the largest effect. Their status should therefore be stated outright, either in scope or out of scope, and never left to assumption.